**Keeping existing workspace data while pairing a Grid**

An organization that linked individual Slack workspaces to Claude Tag earlier and now wants to pair its whole Enterprise Grid should not disconnect those workspaces along the way. Left connected, they hold on to both their pairings and their Claude data. To verify the result, look at the **Status** column of the **Connected workspaces** list: a Grid showing **Enterprise Grid** and **Active** there has its Grid-wide pairing in place.